**Q: My long-running `claude remote-control` terminal warns "The program file this Remote Control started from is gone". Must I restart it immediately?**

Only if Claude Code is installed on network storage. The warning means the program file that your Remote Control server started from is missing, and new sessions run the newer version that replaced it. On other installs, new sessions start without a restart. To move the server itself to that newer version too, stop it and run this again:

```bash
claude remote-control
```

With Claude Code installed on network storage, restart the server now and follow the "Install on network storage" instructions. The fallback to a newer version applies from v2.1.318 on. Before that release, new sessions failed even with a newer version installed.